An engineer at a property management firm has an agent server running in the company data center. Three things now need to talk to it: a tenant-support web app, terminal commands from her laptop, and the tool that creates environments. She wants to know which secret each of them presents.

With self-hosted Claude Managed Agents, where you host the service and the sandboxes yourself, all three use the server API key. This credential authenticates requests to your server. Its holders are your applications, the `ant` CLI, and the admin CLI, `cma-server-admin`, which creates environments and their environment keys.

So she supplies the server API key to the tenant-support app's SDK client, to `ant`, and to `cma-server-admin`. The workers that poll the server for tool work are a different case, because they hold an environment key.